Price and prompt access don't decide how an organization is classified when getting Enterprise Frontier Safeguards (beta, Claude Platform); who uses the product does. Team-only work like coding help is **Internal use**. A service that outsiders use, even at no charge and with no way to prompt the model, gets the other Verification Portal answer. Choose with care, since the answer can apply at once and switching can block some requests while ending internal-only access. That second answer is **Customer use**.